**Claude for PowerPoint: what the add-in does and what stays with the author**

Claude for PowerPoint is an add-in that puts Claude to work inside a PowerPoint presentation. It can bring in data from outside sources and help analyze that data in the deck itself, so raw information becomes presentation-ready findings without the author moving between tools.

Four situations show its range:

- building a board deck from scratch
- adding a section to a client deliverable
- turning a text-heavy draft into something visual
- reviewing a deck before a meeting

The first three involve producing or reshaping slides, and the fourth involves reading slides that already exist.

The work divides into two parts. Claude takes on the mechanical side: generating slides, formatting them, arranging the layout and restructuring content. The author is then free to concentrate on the story that the presentation has to tell, and the author remains in control of the output.

Templates illustrate this division. Claude for PowerPoint respects the template of the deck it is working in. It reads the slide master (the part of a template that sets the shared design of its slides), the layouts, the fonts and the color scheme, and it applies them consistently. A section added to a client deliverable therefore draws on the same design elements as the slides around it. The check belongs to the author when the template is complex or heavily customized: in that case, always verify that the result matches the organization's brand guidelines.